# Leaving the research preview: a decision path for claude.ai MCP tunnels

Some organizations already run an MCP tunnel, the link that lets claude.ai members use a private Model Context Protocol (MCP) server, from the claude.ai research preview. These questions, taken in order, determine the next move.

**1. Which kind of migration is this?** Migration of a Claude Enterprise MCP tunnel has two cases. Upgrading the release of the tunnel stack (the containers in your network) is one; exiting the research preview is the other. A tunnel belongs to the preview if its page carries a **Beta** badge or **Beta token**, or lacks a **Connect tokens** section.

**2. Is the organization eligible?** In claude.ai, tunnels exist only on the Claude Enterprise plan. Certain compliance configurations exclude them even there, and the HIPAA configuration is one example. If either condition blocks you, stop here.

**3. Has Anthropic granted access?** Holding the Enterprise plan is not sufficient, because tunnels can be used only once the organization has been given access. Seeing a **Tunnels** page is not proof for a preview organization: it already has that page and must still ask before upgrading. The request goes to your Anthropic account team, with the organization ID from **Organization settings > Organization and access**.

**4. Where does the stack run?** The hosting environment picks the deployment tool:

- Kubernetes: set up with Helm.
- A Linux host: set up with Docker Compose.

Whichever applies, the setup path includes a test of a tool call.